**An empty list after a mid-block stop: the `redacted_thinking` case**

Finding no unfinished block in a paused Claude response doesn't prove that it stopped between blocks. It may have stopped within a `redacted_thinking` block, which has no incomplete type and so isn't listed. The list in question is `incomplete_content`, part of the Resumable Messages beta on Claude Platform. For tool calls its items are typed `incomplete_tool_use`, `incomplete_server_tool_use` or `incomplete_mcp_tool_use`; the others are `incomplete_text`, `incomplete_thinking` and `incomplete_connector_text`. Code that switches on the type should allow for new ones, since the set can grow.